Some limits on a modernization plan cannot be derived by reading the legacy code: what a human said about scope, local build and test, bespoke build infrastructure, prior attempts and off-limits areas (preflight Check 0), and whether the system is a slice of a larger codebase with outside dependents on its code (the Check 6 scope boundary). The code-modernization plugin's `modernize-brief` command ranks these above whatever the code suggests and tells Claude not to substitute a guess for a human's answer. They are kept in `PREFLIGHT.md`, which the command reads if it is present.